Mei runs a Claude prompt that extracts order numbers from customer messages. Every Friday she compares outputs with the correct numbers by eye, and the list keeps growing.

An order number is either right or wrong, so this job calls for code-based grading. In an eval, a test that models take on inputs with known expected answers, code-based grading means your code confirms that an answer equals its expected answer exactly, or that it contains a key phrase. Claude Academy's Introduction to Evals course ranks it as the quickest and most reliable of the three grading methods, ahead of an LLM judge (a second model that checks answers) and human grading, and it scales to any number of cases. In Python, the two checks are short:

```python
exact_match = answer == expected
has_phrase = key_phrase in answer
```